A developer on a small support team has been using a Claude plugin to plan a Zoom integration, and her lead asks where its guidance on Zoom's Rivet JavaScript library comes from. She needs a list she can check.

The answer is in the rivet-sdk skill of the partner-built Zoom plugin, in Anthropic's knowledge-work-plugins GitHub repository. The skill's source map, `references/source-map.md`, lists the crawled documentation behind it. From developers.zoom.us it names the Rivet JavaScript page `javascript.md` and six pages beneath it, on getting started, authorization, APIs and events, configuration options, deployment and event shortcuts:

```
get-started.md
authorization.md
apis-events.md
config-options.md
deployment.md
event-shortcuts.md
```

These local copies sit under `tools/zoom-crawler/raw-docs/developers.zoom.us/docs/rivet/javascript/`. The map also lists a TypeDoc crawl of zoom.github.io/rivet-javascript, stored at `tools/zoom-crawler/raw-docs/zoom.github.io/rivet-javascript/`.